**Thinking block compatibility: one rule set, checked per model**

Compatibility between Claude models' thinking blocks doesn't vary by platform. Whether a destination model reads a block is the same on the Claude API, Amazon Bedrock, Claude Platform on AWS, Google Cloud, and Microsoft Foundry. A history that has passed through several models needs one check for each of them. For example, before moving to Claude Sonnet 5.6, look up Claude Opus 5.5 blocks (read) and Claude Fable 5.1 blocks (not read) separately.